# Cost Investigation: Paying for Stale Thinking on Claude Haiku 5.5

**Question from finance.** A triage bot on Claude Haiku 5.5 inserts a timestamp into its system prompt each turn and has never logged an error. Can it still be paying for failed thinking blocks?

**Background.** Requests that return thinking blocks to a model with preserved thinking get a prefix check, which fails when `system`, `tools`, or an earlier message has changed since a block was produced. A fresh timestamp in `system` is such a change. Claude Haiku 5.5 shares the "Possible 400 error" label with Claude Fable 5.1, Claude Opus 5.5, and Claude Sonnet 5.5. While `prefix_mismatch_behavior` is unset, these models give one of two outcomes: a rejected request, or no error at all.

**Finding.** Yes, it can. In the no-error case the failing blocks go to the model as ordinary input and are billed. There is a quality cost too, because Claude Haiku 5.5 then works from reasoning about content that has since changed.

**Why the logs may be clean.** The bot runs on Claude Models on Google Cloud (Google managed), in a project whose first Claude use predates August 31, 2026. On that platform the 400 error for these four models applies to projects that first used any Claude model there on or after that date. Amazon Bedrock applies the same date to AWS accounts. An older project or account can get either outcome, so silence so far is no guarantee.

**Required work.** The bot is not append-only and leaves the setting unset, which obliges it to cover both behaviors: catch the 400 error, and watch for failing thinking that reached Claude. It is possible to check which case a request gets, but the code should handle both regardless.